**What habits should I adopt when writing code against the Zoom Video SDK React Native wrapper?**

The architecture guide in the partner-built Zoom plugin for Claude, found in Anthropic's knowledge-work-plugins repository, gives three pieces of advice. One concerns events: centralize your event handling logic. Another concerns what the helpers send back. Helpers are the wrapper's modules for areas such as session, video and recording, and the guide says to treat their return codes as versioned contracts. The third is about the more advanced helpers, which the guide says to guard behind capability checks where possible. That last recommendation carries the qualifier "where possible", while the other two are stated without conditions.